The Claude for Government host and the Claude for Government sign-in service are both reached over HTTPS on port 443. Claude for Government publishes no IP addresses for either one. An agency preparing its network for Claude Desktop therefore adds both to its allowlist by hostname, since there is no published address list on which to build IP-based rules.